Step 3 of the reg-feed-watcher skill is called Enrich. In this step the skill, which belongs to the regulatory-legal plugin in Anthropic's claude-for-legal repository, adds four things to each item ranked above the FYI tier: a one-line summary of what changed, a relevance hook saying why it might matter ("this is about [practice you do]"), a link to the item's source, and the effective date or comment deadline if one applies. FYI items are counted and not summarized one by one.